**Q: Nothing runs on a remote host until the user actually hits send in a Code session, correct? I'm reviewing our third-party (3P) Claude Desktop setup for SSH and WSL.**

Not correct as of Claude Desktop v20.3155.1 (2026-12-24). That release changed new Code sessions over SSH and in WSL for 3P deployments: Claude Code can start there as soon as a person types in a trusted folder.

Two things follow even when no message is ever sent. Hooks and MCP servers can run on the SSH host or in WSL. The host also gets your model provider's credential. For your review, treat typing in a trusted folder as the point where a new session can begin, and not the moment a message is sent.